A backend developer named Tomás heard that his company's Claude subscription can hunt for security holes in source code, but nobody in his organization has switched it on. He asks his team lead to do it, and she wonders whether she is the right person.

What Tomás is after is Claude Security, the vulnerability scanning capability available in beta on Claude Enterprise plans. It is enabled for the organization by an owner, and that owner's own seat must include Claude Code. The setting is in Organization settings > Claude Security, at claude.ai/admin-settings/claude-security.

Unless the team lead is an owner with such a seat, she should pass the request to someone who is. Tomás will also need a seat that includes Claude Code to use Claude Security, and on seat-based Enterprise plans usage credits must be turned on.